Preparing a training session, legal operations analyst Ruth needs a complete inventory of the workflows in her team's contracts plugin, along with where each one sits on disk.

The `skills/` folder of the Commercial Counsel plugin (`commercial-legal`) in Anthropic's claude-for-legal repository holds eleven skills:

```
skills/
├── cold-start-interview/
├── review/
├── review-proposals/
├── vendor-agreement-review/
├── nda-review/
├── saas-msa-review/
├── renewal-tracker/
│   └── references/renewal-register.yaml
├── escalation-flagger/
├── amendment-history/
├── matter-workspace/
└── stakeholder-summary/
```

Each skill has its own subfolder, and `renewal-tracker` also contains `references/renewal-register.yaml`. Ruth can give trainees a short description of several skills. `nda-review` does GREEN/YELLOW/RED triage, `escalation-flagger` matches issues to the escalation matrix and drafts the approver ask, and `stakeholder-summary` produces a two-paragraph business translation of a legal review. `amendment-history` summarizes changes across a base agreement and its amendments.